**Local filesystem access and the text editor tool**

Local filesystem access comes with the Claude API text editor tool: `str_replace_based_edit_tool` runs in the developer's environment and works on the files there. For that reason the implementation needs proper security measures, and four checks are called for:

- Validate file paths to prevent directory traversal, meaning a path that leads outside the intended directory.
- Create backups before making changes.
- Handle errors gracefully.
- Implement permissions checks.

The developer adds these to the application code that carries out Claude's commands.